**Upgrade checklist for Claude API version `2026-10-21`: we run an older model, so the sampling knobs should still work there, right?**

They won't. On Claude API version `2026-10-21`, sending `temperature`, `top_p` or `top_k` produces a 400 validation error, and the rule covers every model. Choosing an older model gives no exemption, because the restriction comes with the API version itself.

One of the three parameters is enough to fail the request, and the value you pass makes no difference. Add a step to your checklist that deletes all three keys from request bodies, including any defaults that a shared helper or config file fills in. The error type is `invalid_request_error`, which is not retryable, so the call keeps failing until the parameter is gone.